# Design note: the subject check for a Claude Tag authorization server

**Context.** Claude Tag's grant request to an authorization server carries an identity token but no `client_id` and no `client_secret`. The server has one client for Anthropic's issuer that accepts the grant unauthenticated. All organizations receive tokens from that same issuer, so the subject check, which confirms that a token belongs to our organization, is what keeps other organizations out.

**Minimum rule.** Reject every token whose `sub` doesn't begin with our **Subject prefix**, `wimse://identity.anthropic.com/org/<your organization ID>/agent/`. Pinning `iss` and rejecting any `tenant` other than our organization ID is equivalent.

**Preferred rule.** Where the use case allows, accept only the full subjects of our own agents, an agent being Claude's identity in one Slack channel. A subject joins the list only after someone confirms that it starts with the prefix. The list needs upkeep: deleting and recreating a channel changes its agent ID, and the ID can also change when a channel is shared with another workspace in the Enterprise Grid or stops being shared.

**Permissions.** The server decides what each agent may do, and the agent ID at the end of `sub` is one basis for that decision. Opaque claims that we don't recognize are ignored. A repeated `jti` may be rejected, because every grant has a new one.

**Operating limits.** The endpoint can't rely on redirects, which the request doesn't follow, and the exchange has about 10 seconds to finish.

**Testing.** The console's connection check doesn't run for token endpoints; registration lists the audience as a gateway with the check marked **Skipped**. **Register server** stays disabled until an admin selects **This authorization server checks that each token's subject belongs to your organization**. That checkbox is the admin's confirmation and tests nothing, and a server without the check must not be connected.